A contractor maintaining a solar-installation quoting tool kept clicking **Refresh** on a linked cloud account in Anthropic's Verification Portal, assuming the problem would clear if she retried. Every attempt produced the same text: “The Claude Platform organization on this account is already managed under another Verification Portal profile”.

This message has two remedies. She can sign in as an admin of the Claude Platform organization that is on the account. Alternatively, she can contact Anthropic support at https://support.claude.com/en/articles/9015913-how-to-get-support, including her organization's name, the account's ID, and the exact wording that she saw.

Clicking **Refresh** again after a few minutes is the advice for a different message, “No Claude Platform organization was found for this account”, when the organization is newly created. Hers tells her that another Verification Portal profile already manages the organization.